A gateway operator routes Model Context Protocol (MCP) requests by customer name, reading a header that mirrors a tool argument. Customers with non-English names fall through every rule, and the logs show values beginning with `=?base64?`.

The clients are behaving correctly. Under SEP-2243 (created 2026-02-04, Final), which covers MCP's Streamable HTTP transport, a value that cannot be safely represented as a plain ASCII header value MUST be sent as Base64 of its UTF-8 representation:

```text
Mcp-Param-{Name}: =?base64?{Base64EncodedValue}?=
```

The prefix `=?base64?` and the suffix `?=` mark the value as encoded. Both markers are case-sensitive and MUST appear exactly as shown, in lowercase. Servers and intermediaries that need to inspect such values MUST decode them, so the operator's gateway has to strip the markers and decode before matching customer names. Later protocol changes are found in the current MCP specification rather than the SEP.